# Design note: who checks addresses when the Claude apps gateway uses hostnames

The Claude apps gateway has an SSRF guard, a check on the address that a hostname resolves to. Two modes hand the forward proxy a name instead, and both move that check to the proxy.

**Proxy-only egress** (v2.1.277 or later) serves proxies that refuse `CONNECT` to an IP and pods that cannot resolve public DNS names and reach other hosts only through the proxy. A proxy that connects anywhere removes the guard for what it carries, so its allowlist must be at least as strict as the gateway's check. It must refuse, by name and by resolved address, cloud metadata endpoints such as `metadata.google.internal` and `169.254.169.254`, link-local addresses, its own loopback, and `0.0.0.0`. It must also allow everything the gateway needs, including an internal collector and hosts configured by IP. The gateway refuses `localhost`-style names in this mode, so a loopback collector or identity provider (IdP) needs a proxy-reachable address.

The switch is the environment variable `CLAUDE_GATEWAY_PROXY_IS_EGRESS_BOUNDARY=1`, so that no `gateway.yaml` edit can relax the check:

```bash
export HTTPS_PROXY=http://proxy.corp.example.com:3128
export NO_PROXY=
export no_proxy=
export CLAUDE_GATEWAY_PROXY_IS_EGRESS_BOUNDARY=1
```

**Connecting to the IdP by hostname** (v2.1.331 or later) shifts the check for proxied IdP names. It takes `oidc.use_proxy: true` plus `CLAUDE_GATEWAY_IDP_CONNECT_BY_HOSTNAME=1`, with the discovery document's hosts absent from `NO_PROXY` and `no_proxy`. Proxied IdP URLs need `https`, since `http://` yields `ECONNREFUSED_SSRF`. The proxy allows the IdP's hosts and rejects names resolving to loopback, unspecified, link-local, or cloud metadata addresses.